If the only place people need your system is a single app you build with the Claude API, the app can handle the connection on its own. Picture an intranet help page for booking meeting rooms: it presents Claude with a tool called `book_room`, then contacts the room booking API itself to reserve the room. This pattern is known as direct API calls, and it works only within that one app.